**`anthropic.session.turn` and the sampled flag**

`anthropic.session.turn` spans, and the spans under them, follow the sampled flag of the request that led to the Managed Agents turn. The sampled flag is part of the trace context, sent in a `traceparent` header. One exception applies: the Claude API still emits a turn that starts when a workflow run ends, even if the session's requests had the flag off. Also, when a new message ends a turn that the API didn't emit, the API doesn't emit the following turn.